A warehouse-software company has two Claude jobs that one inexpensive model handles poorly. Its scheduling agent does routine steps well and stalls only on hard decisions. Its manual-review job covers more material than fits in one context window. Anthropic measured a second model in two shapes, and each job matches one.

The scheduler suits the advisor strategy, in which the lower-cost model consults another model, the advisor. It can help only when the lower-cost model actually consults it. Before committing, price the advisor's model alone at low effort, and measure the consult rate, meaning how often the advisor gets asked.

The manual review suits the orchestrator strategy: split the work and hand the parts to lower-cost models.

Both are multimodel levers, which are narrower than prompt caching. Caching was usually the largest lever in Anthropic's measurements and should be turned on first.